**Shared spreadsheets and idea boards in Claude**

For a spreadsheet with formulas spanning several tabs and cells edited together, a Claude user starts an artifact from the Sheets template. Working through ideas with Claude on a shared board calls for the Whiteboards template instead. Each of these is in beta. Team plans enable the pair by default, whereas an Enterprise user won't have either one until an owner of the organization switches it on.